**Setting up security review: a workflow file and a command**

To have pull requests reviewed in GitHub Actions, a user adds a workflow file to the repository. To get the plugin itself, the user runs this in Claude Code:

```
/plugin install claude-security@claude-plugins-official
```

The command installs the Claude Security plugin, whose pull request review, findings triage and attack surface analysis Anthropic announced in beta on Nov 24, 2026.